**Our experiment showed no lift over the current version. I still think it's worth writing up and sharing with the team. Am I wasting everyone's time?**

You are not. The performance-report skill in Anthropic's Marketing plugin advises documenting all tests and results, regardless of outcome, and sharing the learnings across the team. Its reasoning is that failed tests are valuable information. It also addresses your exact case: a test that confirms the status quo is not a failure, because it builds confidence in your current approach. A write-up showing that the existing version held up belongs in the team's record alongside the wins.